**When does the retention clock start for a Claude Enterprise chat?**

*Q: We have a 30-day retention period on our Claude Enterprise plan. I started a long conversation 28 days ago and I'm still adding to it daily. Will it vanish in two days because it's about to turn 30 days old?*

A: It won't. Custom data retention on Claude Enterprise plans is based on the last observed activity, and creation date is not what counts. For a chat, the retention period starts from the time of the last message in the conversation, so a message sent today means the 30 days run from today. One exception applies: custom retention periods set for projects supersede those set for chats, so check the project period if this conversation lives inside a project.